Auto mode in Claude Code was available in research preview for Claude Code Max users as of April 16, 2026, and could be toggled on with Shift+Tab. Anthropic says it cuts cycle time on tasks where the user trusts the model to execute safely without frequent check-ins. In its best practices for Claude Opus 4.7, Anthropic called auto mode an especially good fit for long-running tasks where the full context has been provided up front.